On every turn, a chess-coaching app built on the Claude API reloads a game's chat from its database and sends it to Claude Fable 5.2, including the model's earlier `thinking` blocks. Its developer wonders whether storing those blocks intact is all it takes for Claude to keep using them.

Storing them is only part of it. Claude Fable 5.2 has preserved thinking, a check the API runs on replayed `thinking` blocks. Each block's `signature` records the conversation that produced it, meaning the top-level `system` prompt, the set of `tools` and every message before the block, together with the model that produced it. When the transcript comes back, the API recomputes that record from what the app sent and requires a match. The coaching app therefore has to reload the system prompt, the tool set and the earlier messages as they were first sent, and then add the new turn at the end.